For zero data retention (ZDR), the status of Claude Platform's Files API is "Not eligible". The Files API follows a create-once, use-many-times approach: a file goes into Anthropic's storage, receives a `file_id`, and remains there for later requests to reference. Retention of a file ends in one of two ways. Either the file is explicitly deleted, or it reaches its configured expiration. Until one of those happens, the file is retained.